**From an empty folder to a TypeScript MCP server project**

Starting a Model Context Protocol (MCP) server in TypeScript takes four steps: make and enter a project directory, initialize npm, install packages, and create the entry file. These Windows PowerShell commands do that for the quickstart's weather server:

```powershell
md weather
cd weather
npm init -y
npm install @modelcontextprotocol/server zod
npm install -D @types/node typescript
md src
new-item src\index.ts
```

The compiler and Node.js types come in as dev dependencies through `-D`. The regular dependencies are `zod` and the MCP server package, `@modelcontextprotocol/server`. Node.js 24 or later and TypeScript MCP SDK 2.0.0 or later are required.